**Q: My MCP server is already running at a URL instead of being launched as a local command. How do I point a Spring AI Java client at it?**

Use the Streamable HTTP transport, which Spring AI's Model Context Protocol (MCP) client supports alongside `STDIO`. You configure a connection URL as a property:

```properties
spring.ai.mcp.client.streamable-http.connections.server1.url=http://localhost:8080
```

Replace `http://localhost:8080` with the address of your remote MCP server. Check the protocol version too. The Java client in the MCP "Build an MCP client" tutorial uses version 2025-11-25, so it connects to servers that accept that version and not to servers that accept only 2026-07-28.